Every Friday, the office manager at a bike-share operator asks team leads what their staff did in Claude that week and pastes the answers into a spreadsheet. A developer wants to replace this with a script and assumes that access starts with a sales call.

The Compliance API, whose Activity Feed returns an organization's events, fits this job. Access is self-service for Claude Enterprise organizations and for eligible standalone Claude Console organizations, meaning those with no parent organization. The developer needs a colleague who holds the right role, which depends on where setup happens:

- Claude Console: organization admin
- claude.ai: primary owner or organization owner
- admin.claude.com: parent organization owner

If the operator runs a standalone Claude Console organization, for example, an organization admin does the setup, provided that the organization is eligible.